**Q: Python MCP server taking uploads from Claude: what does the token verifier return, and how do I get the token inside my tool?**

In Anthropic's Python sample for the experimental File Uploads and Downloads extension, run with `mcp` 2.3.0, you define `TOKEN_VERIFIER` as an object with an async `verify_token` method. It returns `None` for a token that is invalid, expired, or issued for another server, and an `AccessToken` for a valid one. Server code reads the token with `get_access_token()`:

```python
from mcp.server.auth.middleware.auth_context import get_access_token

token = get_access_token()
```

Keep `TOKEN_VERIFIER` in the server together with `AUTH`, the SDK `AuthSettings` object. Without the two, a call with no token reaches your tool.